**Runs with no person present can't supply input to an MCP server**

A scheduled run, an unattended run, and a non-interactive Claude Code run started with `claude -p` have one thing in common: no person is available to fill in a form or open a link. Cowork, where it's separate from chat, is another place where such requests aren't to be expected. A remote Model Context Protocol (MCP) server used in these settings can't count on elicitation, the feature in specification version 2026-07-28 that asks a person for input during a tool call.